**Why a `bypassPermissions` session didn't ask about `.mcp.json` servers**

Claude Code usually wants approval in an interactive session before it uses a Model Context Protocol (MCP) server that a project defines in `.mcp.json`. If you started the session in `bypassPermissions` mode and no approval prompt for those servers appeared, check your user settings and the managed settings. Claude Code omits the prompt in such a session when either of them sets `skipDangerousModePermissionPrompt`.